After a setup token leak, the engineer for a public library consortium prints one certificate authority (CA) fingerprint from the production cluster and calls the inventory complete. The consortium's Claude Enterprise MCP tunnel also has a stopped Docker Compose install from a pilot, a second Helm install in that same cluster, and a host that was added to another Compose install.

The list of expected CAs needs the fingerprint of every install of the tunnel. Stopped installs count, and so do installs that share a cluster or host with another one. On Helm, the engineer runs the fingerprint command with each install's own name and cluster context. On Docker Compose, it runs in each install's own deployment directory. An added host uses the CA of its first host. The Owner then compares the list with **Certificates** on the tunnel's page.